**What attribution data does a memory version carry? We review changes weekly and want names next to them.**

Every memory version, the immutable snapshot that a Claude Managed Agents memory store (public beta) records for each mutation, includes `created_by`. This is an actor object, and its `type` is one of three values: `session_actor`, `api_actor` or `user_actor`. Your review can group changes by that type.

Redaction adds a second layer of attribution. Once a version has been redacted, which scrubs its content, it also records `redacted_at` and `redacted_by`, telling you when the scrub happened and who performed it. The original actor and timestamps survive redaction, so `created_by` remains available on a redacted version. When you already know which session or key interests you, the version list can be filtered by `session_id` or `api_key_id`.